**Q: Rotation change with claude-tag-oncall: how does it go?**

The `oncall-handoff` skill handles it, either on a schedule or when someone asks. It posts the summary directly as the report, and every number in it links to its source. The outgoing oncall can correct the report in place. The skill then walks the incoming oncall through the open items, and once that person confirms, it notes the acknowledgement at the top of the report. When the run is unattended, the report opens with a run-summary block and a per-day chart.